**In the cwc-long-running-agents setup, is it enough for Claude to just tick off finished items in its progress file?**

No, checking off is one of three updates. The example CLAUDE.md in anthropics/cwc-long-running-agents tells Claude to update `PROGRESS.md`, the handoff note between sessions, after each completed item. Claude is to check off what is done, add what it learned, and note what comes next. The file gives its reason in one sentence: "Future sessions read this file cold." The next session is told to read `PROGRESS.md` before doing anything else, so the lessons and next steps recorded there are what it starts from.